**AWS shop here, and our teams reach Claude in different ways. One is still on bedrock-runtime. Are they left out of automatic tool result clearing?**

They're included. Tool result clearing is one of the two strategies in context editing (the other is thinking block clearing), and context editing works with the Messages API on all three Amazon-side options:

* Amazon Bedrock
* Amazon Bedrock (bedrock-runtime)
* Claude Platform on AWS

Each of the three lists the feature as beta with support for all models, so the bedrock-runtime team has the same status as the others. The required beta header is `context-management-2025-06-27`. Edits happen server-side, removing specific content from the conversation history before the prompt reaches Claude.